# Design note: alert rules for MCP tunnel logs

Some alarming lines from a Claude Enterprise MCP tunnel are routine. This note sorts four messages from the tunnel client and the proxy by whether a person has to act.

**Don't alert on a single reconnect.** The tunnel client's log uses the word `relay` for Anthropic's tunnel endpoints. `relay disconnected, reconnecting` is expected, since Anthropic can close a connection at any time, such as during its own deployments. The client reconnects unaided, and new requests travel over another open connection. Alert when one of these conditions holds, and troubleshoot the connection:

- The `attempt` value keeps rising.
- All connections stay down for more than 1 minute.
- A pod stops being Ready.

**Don't rotate tokens on service errors.** For `HTTP 503 Service Unavailable` and `authentication service unavailable`, wait for the tunnel client's retry. A new token doesn't help.

**Always alert on an outdated client.** `is below minimum supported version` calls for an upgrade to the latest release. The exception is a research preview tunnel on a release before 3.0.0, which follows the upgrade from research preview.

**Write the loopback rule per platform.** The proxy warning `connection from a non-loopback address` needs two rules. On Docker Compose it appears for each request, and it's expected when `peer_addr` is the address of the `tunnel-client` container, so alert only on other addresses. On Helm it means that something other than the pod's tunnel client connected to the proxy. The responder checks that the cluster's network plugin enforces NetworkPolicy and that this value is set:

```yaml
networkPolicy:
  ingress:
    enabled: true
```

Proxy and client guidance here applies to research preview tunnels only from release 3.0.0.